**Question:** First time doing this, and I'm not a scripting person. Which options do I pick in the Claude Console for the workspace that carries our customers' EFS traffic?

**Answer:** Open the Workspaces page at https://platform.claude.com/settings/workspaces and follow **Create workspace**. Make these selections:

1. Choose **Enterprise Frontier Safeguards** (EFS).
2. Pick your bucket for both storage settings.
3. Select your customer-managed key, if you use one.

Attaching a key is permanent, so confirm that it's the right one. Also check whether this step applies to you: a company whose customers all hold their own key and bucket skips creating this workspace. Never send protected health information (PHI) to the EFS workspace.